**I edited my Claude Code plugin and nothing changed. Where do I even start looking?**

Run four checks in this order, since each one shows you something Claude Code did with the plugin:

1. In your shell, run `claude plugin validate <path>` to check the manifest and the frontmatter of the skill, agent, and command files.
2. In the running session, run `/reload-plugins` so that your edits on disk are applied.
3. Still in that session, open `/plugin`. The **Installed** tab shows the plugin and the components that were found, and the **Errors** tab shows what failed and why.
4. Back in the shell, run `claude plugin list` to see `Status: ✔ loaded` or the load error. For a plugin under development, put `--plugin-dir` and its path before `plugin list`.